**Q: Claude Code is in a Docker container with `--network none`. I mounted the host proxy's socket and pointed `HTTP_PROXY` at a localhost port. Is that the whole setup?**

One step remains. In this design the proxy runs on the host, and the container reaches it through the Unix socket you mounted, for example with `-v /var/run/proxy.sock:/var/run/proxy.sock:ro`. When `HTTP_PROXY` or `ANTHROPIC_BASE_URL` names a port on `localhost`, you have to relay that port to the socket, and the relay belongs inside the container.